# Questions about listing a plugin in Anthropic's directory

**Where do I submit a plugin so that Claude users can find it?**
Use the developer portal at claude.ai/directory/manage. The plugin is submitted from the GitHub repository that holds it.

**Where will people be able to use it?**
They add it from claude.ai, and it is then usable in chat, in Cowork, and in Claude Code.

**Is only the first release checked?**
No. Anthropic checks each version before that version can go live.

**What does the submission flow look like?**
It begins with **Submit new**, followed by the choice **Plugin bundle**. Five steps come next, in this order: **Source**, **Listing details**, **Data handling**, **Compliance**, and **Review and submit**. The final action is selecting **Submit for review**.

**My repository contains four plugins. Can one submission cover them all?**
It can't. A submission corresponds to one plugin folder, so four plugins take four submissions even when they share a repository.

**How does the directory learn about my new versions?**
The **Review and submit** step includes **How new versions reach the directory**. You choose between **GitHub push webhook**, which is the default selection, and **Scheduled check only**.

**If I choose the webhook, do scheduled checks stop?**
They continue. Under both options the directory periodically checks for new commits on the tracked branch or tag, meaning the branch or tag it follows for new versions.